**Chat log: a developer and an Azure administrator plan Claude in Microsoft Foundry**

**Tomás (developer):** I need two Claude models for the search project. Do I ask you for two Foundry resources?

**Ines (administrator):** One is enough for that. Foundry has two levels. The resource is the upper one, and it is where security and billing are configured. The things your API requests call are deployments, each an instance of a Claude model, and a resource can contain more than one.

**Tomás:** So you look after the resource and I create the deployments inside it.

**Ines:** That split works for me.

**Tomás:** If we decide to limit which networks can reach Claude, what do we change?

**Ines:** We would add the Foundry resource to a private network, meaning an Azure Virtual Network. That is the option for restricting network access.

**Tomás:** I've started the first deployment, and the portal is showing terms and asking for an industry. Did I take a wrong turn?

**Ines:** No, that step appears on the first Claude deployment. Claude usage in Microsoft Foundry is paid for through the Azure Marketplace, and those are the Marketplace terms. You review them, select an industry, and then select **Agree and Proceed**.

**Tomás:** What does that button commit us to?

**Ines:** It does two things: it accepts the terms, and it subscribes you to the Azure Marketplace offer. Read the terms before you select it. After that, you go on to configure the deployment and select **Deploy**.

**Tomás:** Got it. I'll put both deployments in your resource and send you their names once provisioning completes.